The `claude_in_chrome` value of `product_surface`, the product identifier in Compliance API session responses, covers only part of Claude in Chrome activity. It marks local sessions, run on the user's machine, from the classic side panel and scheduled shortcuts. A Claude in Chrome conversation can instead be a remote session or a chat. Session coverage of this product is in beta and limited to Claude Enterprise organizations.